**Q: I've done a few ports, and I assume the run1-toml rulebook in Anthropic's code migration kit let agents tidy up the Python design or speed things up as they went. Did it?**

No. The Translation Rulebook for porting toml 0.10.2 from Python to TypeScript, kept in anthropics/code-migration-kit-with-claude-code, requires a structure-preserving translation and says, "You are translating, not improving." One .py file becomes one .ts file, with the same function and class boundaries and the same control flow. The first pass optimizes for behavioral fidelity, not performance. When an agent knows that a translation is slow, it marks the spot with `PERF(port):` and moves on instead of optimizing.